**Q: When someone asks our assistant "show me sales by region," it dumps a list of numbers. Then they ask ten follow-ups to dig in. Is there a better way with MCP?**

Yes, exploring complex data is one of the cases MCP Apps suit well. An MCP App is an interactive HTML interface that your Model Context Protocol server returns and the host renders in the conversation. For a regional sales request, the app can draw an interactive map. Users click a region to drill down, hover to see details and switch between metrics, and none of that takes another prompt. This works in clients that support the MCP Apps extension, and support differs from one client to another.